"det(Hessian) = 0, ruled surface, decoupling fails" describes the phase log(2πm−θ), but the base phase is nθ − t·log(n), whose Hessian has det = −1. The obstruction lived in the proxy rather than in the starting object. Whenever one obstruction defeats 3 or more independent approaches, a verifier should ask whether it concerns the original object or something a reduction produced, then go back and check the original directly. Anthropic's math-olympiad plugin records this in `verifier_patterns.md` as Pattern 19, "Derived obstruction vs base obstruction".